**We're drafting an upgrade plan, and I wrote "move everything to the 5.6 generation of Claude," including Haiku, Fable and Mythos. All the latest models carry the same version number, right?**

No, and the plan should name each version separately. The latest Claude models covered by Anthropic's migration guides (the Claude Platform guides for moving off previous Claude versions) span three version numbers:

- **5.6:** Claude Opus 5.6 and Claude Sonnet 5.6
- **5.5:** Claude Haiku 5.5
- **5.2:** Claude Fable 5.2 and Claude Mythos 5.2

Your "5.6" wording is therefore right only for Opus and Sonnet. For the remaining models, write Claude Haiku 5.5, Claude Fable 5.2 and Claude Mythos 5.2, which are the names that their migration guides use.